Cost carries heavy weight in a sourcing engineer's comparison of two casting approaches, yet the plant's business system isn't connected. What he does have is a supplier's written estimate for each approach. Should the cost column simply stay empty?

The trade-study-report skill in Anthropic's Claude for Manufacturing plugin reads cost from the ERP, the enterprise resource planning system (Oracle NetSuite or Infor M3), when one is connected. When ERP cost is not available, the skill tells Claude to price from a supplied estimate or a document, with its source, rather than leave cost unscored. He pastes in or shares the estimates, and each cost score names where its figure came from. That matches the skill's rule that every score in the comparison table is cited to its source.